Offered on select Claude models, adaptive thinking lets Claude decide per request whether to reason and for how long. Its data handling status on Claude Platform has two parts. For zero data retention it is eligible, with restrictions that apply to Covered Models. For HIPAA readiness it is eligible as well. The applicable endpoint for both is `/v1/messages`.